An integration at a property management company stored each channel's identifier months ago, and one of them now returns 404 even though the Slack channel is alive and Claude works in it. A Claude Tag Slack channel's `id`, which starts with `slch_` and is returned by the beta Claude API endpoint `POST /v1/organizations/claude_tag/slack_channels`, stays fixed while the channel is set up, except that a channel that is not configured can get a new one. Removing a channel and setting it up again also yields a new `id`. The old identifier goes on returning 404. The fix is to look the channel up by its Slack identifiers, `channel_id` and `workspace_id`, and save the new `id`. `created_at` stays unchanged for as long as `id` does.